Halfway through a long task in Claude Code, data engineer Mei notices that Claude is working on the wrong table. She has already typed two corrections and pressed `Enter` on each, but they sit waiting while a third note is half-written in the input box.

Messages entered during a turn are queued, and `Ctrl+Enter` sends them without waiting. The key requires Claude Code v2.1.275 or later. Mei's two queued messages go out right away, and her draft is queued behind them.

Depending on what Claude is doing, the key either moves running work to the background or interrupts the turn. In shell mode, where input starts with `!`, the key only queues the command. In terminals that don't report extended keys, `Ctrl+Enter` arrives as plain `Enter`, so `Ctrl+X Ctrl+S` is the key to use there.